**Worked example: a two-week freeze on a nightly job, over raw HTTP**

A team runs nightly ticket triage as a scheduled deployment in Claude Managed Agents, a beta that requires the `managed-agents-2026-04-01` header. A scheduled deployment creates an agent session each time its cron schedule fires. The team wants the job quiet for two weeks while the ticket system is migrated.

On day one they pause it:

```bash
curl -fsSL -X POST https://api.anthropic.com/v1/deployments/$DEPLOYMENT_ID/pause \
  -H "x-api-key: $ANTHROPIC_API_KEY" \
  -H "anthropic-version: 2026-10-21" \
  -H "anthropic-beta: managed-agents-2026-04-01"
```

The deployment now has `paused_reason: {"type": "manual"}`, and no further scheduled triggers fire. A session that started earlier that night is unaffected and keeps running. The other two lifecycle endpoints have the same shape: `POST /v1/deployments/{deployment_id}/unpause` and `POST /v1/deployments/{deployment_id}/archive`.

On day twelve an engineer wants to see whether triage works against the new system. Pausing blocks only the schedule, so she sends `POST /v1/deployments/{deployment_id}/run`. A session is created immediately, and the attempt is written as a deployment run record with `trigger_context.type: "manual"`.

Her webhook handler receives no `deployment_run.*` event for this test, and that is expected. Those events report the started, succeeded or failed outcome of scheduled runs only, and manual runs never emit them. Lifecycle changes to the deployment, such as the pause itself, arrive separately as `deployment.*` events.

On day fourteen the team posts to `/unpause`. The call clears `paused_reason`, and the deployment picks up at its next scheduled occurrence. The nightly triggers skipped during the freeze are not backfilled, so unpausing does not launch a queue of catch-up sessions.